**Q: Every customer of ours gets their own subdomain for our MCP server. Do I need a separate MCP Registry listing for each one? That would be a lot of listings.**

One listing can cover them all. Remote servers in the MCP Registry (currently in preview) can define URL template variables, which are placeholders written in `{curly_braces}` notation inside the `url` of a `remotes` entry. This enables multi-tenant deployments, where a single server definition supports multiple endpoints with configurable values.

For example, you could publish the URL `https://{tenant_id}.analytics.example.com/mcp` and declare `tenant_id` in the entry's `variables` object. Users provide their `tenant_id` when they configure the server, and the template resolves to the appropriate endpoint. A value of `us-cell1` produces `https://us-cell1.analytics.example.com/mcp`.